**Getting a refused skill or command to load again in Claude Code**

Who makes the repair depends on who owns the item. A skill shipped in someone else's plugin needs a rename from that plugin's author, so send the request there. With your own skill or custom command, rename its folder or file, edit its `name:` line, or cut the name to 256 characters or fewer. A session restart follows, except when Claude Code already watches the file's directory for changes. These steps address the startup notice "skill or command name refused".